# Telling Claude Tag's organization errors apart by what you were doing

The action that failed tells you which Claude Tag error you have. If you were setting up Claude Tag and the console turned down a Slack workspace's pairing code because the workspace is paired with another Claude organization, the error is "Already connected to a different organization." If you were linking your own Claude account through **Connect Claude account** and were refused over an organization mismatch, you have the other one, "This workspace is connected to a different Claude organization."